An events company's agent needs two secrets: one for an MCP server that manages venue bookings, and one that its scripts use to call a ticketing service. The developer wants neither value readable by scripts.

Vaults in Claude Managed Agents (beta) hold secrets outside the sandbox, the place where `bash` and file tools run. The two credential types work differently.

An **MCP credential** never enters the sandbox. It is limited to the MCP server URL it is for, which suits the venue server.

With an **environment variable credential**, sandbox code sees a placeholder in place of the secret. Three things limit its use: the hosts the credential allows, its injection location, and the environment's allowed hosts. This suits the ticketing key, with the ticketing host allowed both on the credential and in the environment. Vaults do not narrow what the key may do, so that is set at the ticketing service.